The Claude Agent SDK comes with several privacy safeguards that Anthropic has implemented to protect user data. They include limited retention periods for sensitive information, restricted access to user session data, and clear policies against using feedback for model training. Two documents hold the full details: Anthropic's Commercial Terms of Service and its Privacy Policy.